**`anthropic.session.outcome_evaluation` span**

`anthropic.session.outcome_evaluation` is an OpenTelemetry span that the Claude API emits for Managed Agents sessions, covering an iteration that evaluates an outcome. The kind is `INTERNAL`, and the span has no children. Its parent is the `anthropic.session.turn` span of the turn that started the iteration. That parent relationship holds even when the turn finishes before the iteration does.